Good response and Bad response buttons appeared under Claude's replies in the Claude tab with Claude Desktop v20.3155.1 (2026-12-24), in third-party (3P) deployments where `otlpEndpoint` is set. Ratings and typed comments go to the organization's telemetry collector, whatever `otlpContentCapture` says. In that version, removing the buttons meant setting `otlpDesktopLogLevel` to `off`, which also stops export of the app's events.